**Q: I'm new to this. The Linear × Claude Managed Agents quickstart keeps mentioning webhooks. What is a webhook, and does my server have to keep asking whether something happened?**

No, your server never has to ask. The setup guide (skill.md) for the Linear × Claude Managed Agents quickstart in anthropics/claude-quickstarts sums a webhook up as "call me when something happens." Concretely, it is an HTTP POST that a service sends to a URL you gave it, and the request carries a small JSON body describing an event. You register the URL once. From then on the service calls that URL whenever the event fires, so there is no polling loop to write and no connection to hold open.